**So `client.messages.batches.list()` gave me some kind of page object. What's on it?**

In the Anthropic Python SDK, a page object from a Claude API list method offers these members:

- `.data` holds the items on that page.
- `.last_id` is the next page cursor.
- `.has_next_page()` tells you whether another page follows.
- `.next_page_info()` gives the details that will be used to fetch the next page.
- `.get_next_page()` fetches that next page.

```python
page = client.messages.batches.list(limit=20)

print(page.last_id)
for batch in page.data:
    print(batch.id)
if page.has_next_page():
    print(page.next_page_info())
```

Reach for these when you need more granular control than the auto-paginating `for` loop gives, since that loop moves through all pages automatically. With the async client, add `await` to the `list()` and `get_next_page()` calls.